**`CLAUDE_CODE_SUBAGENT_MODEL`**

`CLAUDE_CODE_SUBAGENT_MODEL` is a Claude Code environment variable that provides the default model for subagents, agent team teammates and workflow agents when they aren't assigned a model another way. It accepts an alias such as `haiku` or a full model name. Two things outrank it: a model given for a single invocation, and the `model` field in an agent's definition, even when that field says `inherit`. Setting `CLAUDE_CODE_SUBAGENT_MODEL_FORCE` changes that order of precedence.

```bash
export CLAUDE_CODE_SUBAGENT_MODEL='haiku'
```